**`additionalProperties` on nested objects**

`additionalProperties` must be set to `false` on every object in a raw JSON schema for Claude structured outputs, the feature that makes Claude's response follow the schema. Setting it at the top level alone is not enough. A Python dict spells the value `False`, whereas JSON, YAML and TypeScript spell it `false`.

```python
schema = {
    "type": "object",
    "properties": {
        "contact": {
            "type": "object",
            "properties": {"email": {"type": "string"}},
            "required": ["email"],
            "additionalProperties": False,
        }
    },
    "required": ["contact"],
    "additionalProperties": False,
}
```